`inferenceProvider` is the Claude Desktop on 3P (third-party) managed-configuration key shown in the app as "Inference provider". Other general keys in the Connection category are `inferenceCredentialKind` ("Credential kind"), `inferenceSessionLifetimeSec` ("Sign-in session lifetime"), `inferenceCustomHeaders` ("Custom inference headers") and `userContentRendererUrl` ("Artifact preview iframe origin"). All five also work with the Admin Console, a further kind of deployment alongside the default routes of MDM profile, local configuration file and bootstrap server.